**Notification for MCP OAuth refresh problems?**

*My agent reaches an MCP server using OAuth. Can Claude Managed Agents tell me when that credential stops refreshing, or do I only find out by reading through the session afterward?*

There is a webhook for exactly this. In Claude Managed Agents (beta), subscribe to:

```
vault_credential.refresh_failed
```

It is the signal for MCP OAuth credentials that cannot refresh. Its name starts with `vault_credential`, so look for it apart from the `session.*` webhooks such as `session.status_idled` and `session.status_terminated`. As with any Managed Agents webhook, verify the signature on each delivery, and keep in mind that a delivery can be missed.